**`429` and `5xx` on a PAR call or code exchange**

`429` and `5xx` statuses other than `501` are retryable when a non-refresh request to the Claude Platform OAuth (beta) token or pushed authorization request (PAR) endpoint returns no string `error`. Use backoff, and treat any `retry-after` header as the shortest allowed wait. Issue the retries from your own code, because an HTTP client's automatic retries might not run for such a response. A status outside `429` and `5xx` points to a fault in the request itself.